`Confirmed by` is a required header line in the floor layout contract of Anthropic's claude-for-manufacturing plugin. It holds the name or role that the person typed, followed by the date. The value is never taken from the account, and the contract states the consequence of leaving it empty as "No value, no save". The Fairview example uses a role:

```
- **Confirmed by:** plant manager, 2026-11-10
```